**CLAUDE.md as an ongoing practice**

CLAUDE.md, the file that supplies Claude Code with project-specific context, is meant to change over time. Anthropic's guide advises treating its customization as an ongoing practice rather than a one-time setup task. Three reasons are given: projects change, teams learn better patterns, and new tools enter the workflow. According to the guide, a well-maintained CLAUDE.md evolves with the codebase.